**Store-side deletions are not always final**

A deletion from a memory store attached with `access: "read_write"` can be reversed by a Claude Managed Agents session running in a self-hosted sandbox (beta). The condition is that the sandbox's copy of the same file was changed since the previous sync. At the next sync the worker, which keeps the sandbox and the store in step, creates the memory again in the store, using the sandbox file as its content.